**Troubleshooting trace delivery in Claude Platform API tracing**

*Set up OpenTelemetry API tracing for Claude Platform, but fewer traces reach our backend than I expected. What should I read to work out why?*

Go to the API tracing page, `https://platform.claude.com/docs/en/manage-claude/opentelemetry/api.md`. Three of its topics bear directly on your symptom: the delivery rules, the limits, and the delivery errors. It also explains workspace selection, which is worth rechecking against the workspaces you meant to trace. The same page shows how to add a destination and how `traceparent` propagation works, so it serves for reviewing the whole setup from the start as well as for diagnosing delivery.